An appliance manufacturer's technician app searches an internal library of repair manuals and passes the matches to Claude. To get answers that point to their sources, the developer disguises every matching passage as a separate document, and the code has become awkward.

Search result content blocks on the Claude API remove that workaround. They are meant for RAG (retrieval-augmented generation) applications, which retrieve material and give it to the model to answer from. A tool returns its search results with proper source attribution, and Claude automatically cites those sources in its response, matching the citation quality of web search. The developer changes the manual-search tool to return search result content blocks, and the document disguise is no longer needed for this custom knowledge base.